A billing team lead notices that one staff member, when unsure, submits two or three near-identical codes for the same illness and hopes one fits. The `icd10-cm-skill` in Anthropic's Claude for Healthcare plugin forbids that habit. It says most miscoding happens at the step of coding at the documented specificity, and it instructs Claude not to hedge on a diagnosis. That means never listing sibling codes, candidate alternatives, or a category plus its children for the *same* diagnosis. The coder commits to the single code the documentation supports for each diagnosis. The skill also supplies a tiebreaker: being torn between two codes for one diagnosis means the documentation is undetailed, and the unspecified code wins. A note that says only "asthma" gets J45.909 alone, with no alternatives beside it.